A program officer at a scholarship fund spends her weeks piecing together scattered information about people who might deserve support, and she asks whether any funder has automated that first reading. Brian Impact Foundation did. The team led by project director Soomin Syd Kim built a platform called the Benevolence Enhancing Expert System, or BEES. BEES uses Claude to turn massive amounts of data into an easy-to-read summary about potential fellows. According to Anthropic's case study, the team had two goals in turning to generative AI: to expand the foundation's fellowship applicant pool and to assess each candidate more thoroughly.